Every Monday, Tomás, an IT coordinator at a school district, wants to see the latest Slack channels to which a Claude Tag Bundle was attached. His first draft downloads the whole list, sorts it by date in a script, and keeps the top entries.

The sorting step is unnecessary. List Bundle Targets, the beta Claude API endpoint at `GET /v1/organizations/claude_tag/bundles/{bundle_id}/targets`, already orders its results newest first by `created_at`. Each result is a Bundle Target, meaning a Slack channel or Slack workspace that the organization owns and that the Bundle is attached to. The first item of the `data` array on the first page has the most recent `created_at` value, and older entries follow. Tomás can request the first page and read from the top.